# Worked example: reading the trace of a three-feature agent run

The Claude Cookbook's context engineering guide (March 20, 2026) ran a research agent on the Claude API with three features active. Tool-result clearing drops old tool outputs and compaction summarizes the conversation; both were enabled through betas. The memory tool stores notes under `/memories`, outside the context window. The clearing trigger was 200,000 input tokens and the compaction trigger was 180,000, values picked for demo visibility.

**Turns 1 to 4.** The agent opened by viewing `/memories`, then read four review files. Context reached 167,185 tokens at turn 3, still beneath both triggers, so nothing was edited. At that point the agent created `/memories/batch1_notes.md`. Turn 4 began at 169,938 tokens and read four more files.

**Turn 5.** The second batch took context to around 330K tokens, past both thresholds. Clearing acted first on the earliest reads, removing 2 tool results and freeing about 81,993 tokens. Compaction followed and processed what clearing had left, swapping the prior turns for a summary of about 2,839 tokens.

**Turn 6.** Context now measured 4,901 tokens. The agent's first action was to view `/memories/batch1_notes.md`, which returned about 2,370 tokens of its own earlier notes to the window.

**Totals.**

| Measure | Result |
|---|---|
| Review files read | 8 |
| Turns | 13 |
| Peak context | 169,938 tokens |
| Final context | 13,749 tokens |
| Context events | 10 |

The session ended with a final answer at turn 13. Its ten events were one compaction, at turn 5, and a clearing on every turn from 5 through 13.